**`opusplan` and automatic model fallback: model switches in Claude Code**

`opusplan` and automatic model fallback are two Claude Code features that change the active model without a `/model` command. `opusplan` can switch between Opus and Sonnet when you toggle plan mode. Automatic model fallback moves the session to a fallback model after a flagged request. Because each model has its own prompt cache (the stored, already processed start of earlier requests), either switch means that the next request begins a fresh cache and is slower and more expensive once.